Moving what another AI service knows about you into Claude begins in that other service, where a prompt gets it to list your stored memories. You then switch to Claude on the web or Claude Desktop, open the import flow, paste in the text and submit it. Those three steps (export, open, paste and import) make up the memory import in Claude's legacy memory experience, the older version still found in a small number of Team and Enterprise organizations. Because imports are experimental, some memories may not carry over.